The `mcp_servers` list in a Claude Managed Agents `agent.md` frontmatter declares the MCP servers that the agent connects to. Field monitor, the template that writes weekly briefs from software blogs, has one entry: a server named `notion`, of type `url`, located at `https://mcp.notion.com/mcp`.

```yaml
mcp_servers:
  - name: notion
    type: url
    url: https://mcp.notion.com/mcp
```